**Q: Two PHP SDK releases mention "delta streaming" for Managed Agents. What did each one add?**

They covered different things. Version 0.34.0 of the Anthropic PHP SDK (2026-06-30) added Managed Agents event delta streaming, while version 0.38.0 (2026-07-22) added threads delta streaming.

Each release also included other Managed Agents support. In 0.34.0, the additions were agent overrides, reverse pagination, vault credential injection scoping, and agent and deployment webhook events. In 0.38.0, they were model effort and initial session events. Event deltas are therefore available from 0.34.0, but a project that wants delta streaming for threads, or model effort for Managed Agents, needs 0.38.0 or later.